Walking the room at an Agent Battle session, a volunteer helper finds several laptops whose Minecraft server won't start. The `/cwc-setup` playbook for this Claude Managed Agents workshop (anthropics/cwc-workshops) covers three Java problems.

For `java not found`, the fix is to install OpenJDK 21 and re-run setup. On macOS:

```bash
brew install openjdk@21 && sudo ln -sfn $(brew --prefix openjdk@21)/libexec/openjdk.jdk /Library/Java/JavaVirtualMachines/
```

On Linux:

```bash
sudo apt install openjdk-21-jdk
```

The other two appear after `server failed — see /tmp/mc-server.log`, and the step is to read that log. `Unsupported class file` means the installed Java is too old, so version 17+ is needed. `Address already in use` means a stale Java process is still holding port 25565, which is handled under "Killing leftovers" in the workshop's CLAUDE.md.